After months away from a side project, Dmitri opened his old Claude Code install, selected a newer model, and had his request refused:

```text
API Error: 400 ... "thinking.type.enabled" is not supported for this model. Use "thinking.type.adaptive" and "output_config.effort" to control thinking behavior.
```

The wording points at thinking parameters, but the cause is the age of his install. His Claude Code version is older than the minimum for the selected model, so the CLI sent a thinking configuration that the model no longer accepts. The fix is to update and then restart Claude Code:

```bash
claude update
```

On the stable release channel, the newest stable release can still be older than the model's minimum, so he would move to the latest channel first. If Dmitri can't upgrade at all, he can run `/model` and select Opus 4.6 or Sonnet 4.6 instead.